A pull request for a karaoke venue's song-request assistant contains a long secret string typed straight into the Go file that connects to Claude. The author explains that it was the quickest way to get things running on his desktop.

Keys should not be hardcoded in a program that uses the Anthropic Go SDK. For local development, including work on Claude Managed Agents, the preferred constructor takes no arguments:

```go
client := anthropic.NewClient()
```

That call finds credentials in `ANTHROPIC_API_KEY`, in `ANTHROPIC_AUTH_TOKEN`, or in a profile made by `ant auth login`, so nothing secret lands in the repository.

An explicit form exists too, using the `github.com/anthropics/anthropic-sdk-go/v2/option` package:

```go
client := anthropic.NewClient(
    option.WithAPIKey("your-api-key"),
)
```

It is reserved for when a specific key must be injected. Running the assistant on a desktop is not such a case, so the author should delete the literal and switch to the first version.